`claude_code_self_hosted_runner_session_init_errors_total` counts sessions on a Claude Code self-hosted runner that failed before reaching init, whether from a checkout hook failure, git prep, a token issue, or a crash of the session child process before init. The runner executes cloud sessions on your hosts (public beta on Team and Enterprise plans). A separate Prometheus counter, `claude_code_self_hosted_runner_session_start_hook_errors_total`, counts `SessionStart` hooks that reported an error outcome, adding one per failing hook execution.